Claude 5.5 and earlier models form a separate group when troubleshooting structured outputs, the Claude API feature that constrains output to a JSON schema. Some causes of problems differ on these models. One example involves enum values, the fixed set of allowed values for a property, which can come back with different capitalization. Identifying the model version is therefore part of diagnosing a mismatch.